**Locating timing and errors in Office agents traces**

A model call's progress in Office agents is marked by `first_token`, `stream_complete` and `stream_error` on `agent.stream`. Conversation summarization is marked by `compaction_start`, `compaction_complete` and `compaction_error` on `agent.compaction`. Failures show up as `exception` on `agent.query` and on `file.upload`, a span limited to Claude.ai sign-ins, and `exception.type` accompanies `exception`, `stream_error` and `compaction_error`. The `agent.query` span also has `file_upload`, with `file_id`, `mime_type` and `content_category`. These timestamped markers of lifecycle transitions and counter-equivalent signals are called span events, and custom OpenTelemetry collectors on Claude Enterprise, Bedrock, Vertex AI or a gateway receive them.